**`use` block for an agent with a toolset and a permission policy?**

*Rust, Claude Managed Agents. Just need the imports.*

One module covers it, `anthropic::types::beta::agents`:

```rust
use anthropic::types::beta::agents::{
    AgentCreateParams, BetaManagedAgentsAgentToolset20260401Params,
    BetaManagedAgentsAgentToolsetDefaultConfigParams, BetaManagedAgentsPermissionPolicy,
    BetaManagedAgentsWebFetchToolConfigParams, BetaManagedAgentsWebSearchToolConfigParams,
};
```

`AgentCreateParams` is what you pass to the beta method `client.beta().agents().create(...)`. `BetaManagedAgentsAgentToolset20260401Params` is the agent toolset, and `BetaManagedAgentsAgentToolsetDefaultConfigParams` holds the toolset's default settings, including a `BetaManagedAgentsPermissionPolicy` such as `auto()`. The last two types configure the web fetch tool and the web search tool individually. Environment types are not in this list, since they belong to `anthropic::types::beta::environments`.